Five turns capture a short exchange in which a Claude-powered trading assistant is asked for a share price: the system prompt, the question, the tool call, the tool's output and the final answer.

```json
[
  {"role": "system", "content": "You are a helpful trading assistant."},
  {"role": "user", "content": "What's AAPL trading at?"},
  {"role": "tool_call", "name": "get_quote",
   "content": "{\n  \"symbol\": \"AAPL\"\n}",
   "thinking": "Need the current price."},
  {"role": "tool_result", "content": "{\"price\": 187.42}"},
  {"role": "assistant", "content": "AAPL is trading at $187.42."}
]
```

In an eval made with `/claude-api build-eval`, the runner (the script that runs the app on each input) saves such a JSON list for each case and repetition under the name `traces/<id>_rep<k>.json`.